**Q: Suppose Kensho is down or my query comes back empty while running the S&P Global earnings preview. I assume Claude is then allowed a quick web search to fill the gap?**

A: It isn't. The `earnings-preview-single` skill in the S&P Global plugin (Anthropic's `anthropics/financial-services` repository) bans generic web search even when Kensho is slow, returns no results or is temporarily unavailable. It names `WebSearch`, `WebFetch`, `web_search`, `brave_search` and `google_search`, extends the ban to any other generic web search tool, and also forbids browsers, URL fetchers and scraping tools. When Kensho Grounding, one of the skill's two permitted data sources, returns nothing, Claude has two options: try rephrasing the query, or write "data not available" in the report. The skill's wording is "NEVER fall back to web search as an alternative."